An application that generates long responses through the Claude API may approach its limit on output tokens per minute. To check, compare the hourly peak of output tokens per minute with the current output limit. The Claude Console draws those two values together for a given rate limit, such as each model's, on its Usage page. The chart to open is titled **Rate Limit - Output Tokens**.